**Fetching only review cases that still await a response**

A plain call to the beta Claude API endpoint `GET /v1/compliance/review/cases` (List Review Cases) brings back open and closed compliance review cases together. To see just the ones on which Anthropic still expects an answer, add `status=open` to the query. The opposite filter, `status=closed`, shows the cases where Anthropic is no longer waiting.

```bash
curl 'https://api.anthropic.com/v1/compliance/review/cases?status=open' \
    -H 'anthropic-version: 2026-10-21' \
    -H "Authorization: Bearer $ANTHROPIC_API_KEY"
```